**Test plan: a Stop button for Claude Managed Agents outcomes**

*Feature under test.* The application runs outcomes in Managed Agents (beta). An outcome is a task with a rubric, scored by a separate grader. Pressing Stop sends a `user.interrupt` event. The application then reads `span.outcome_evaluation_end`, the event whose payload holds `outcome_evaluation_start_id`, `outcome_id`, `iteration`, `result`, `explanation` and `usage`, and whose `result` determines what follows.

*Case 1: Stop while the grader is scoring.* Expect an end event with `result: "interrupted"`.

*Case 2: Stop while the agent is still working and evaluation has not begun.* Expect an end event anyway, again with `result: "interrupted"`. An interrupt during an active outcome triggers the event whether or not evaluation had started. Here `outcome_evaluation_start_id` is `""`, an empty string in place of an event ID. The test passes only if the handler checks the value before looking anything up with it:

```python
def matching_start(end_event: dict, starts_by_id: dict):
    start_id = end_event["outcome_evaluation_start_id"]
    if start_id == "":
        return None  # interrupted before evaluation began
    return starts_by_id[start_id]
```

*Case 3: Stop while the session is paused at its session budget.* Expect the interrupt to be accepted and ignored. No `interrupted` result follows, and the outcome stays active. The interface must not wait indefinitely for a confirmation.

*Case 4: Coverage of other endings.* An outcome can reach a verdict without Stop being pressed. Feed the handler one event for each possible `result`: `satisfied`, `needs_revision`, `max_iterations_reached`, `failed` and `interrupted`. Each value needs its own branch, and the "Stopped" label appears only for `interrupted`.